Hugo freelances on an Unreal fitness app where instructors run live Zoom classes. The meeting interface appears on screen as designed, yet nobody ever gets into the class. He is unsure where to begin, since the visible part looks healthy.

This symptom has its own branch in the fast decision tree of the Meeting SDK Unreal preflight runbook, found in the Zoom plugin of Anthropic's knowledge-work-plugins repository. When the UI loads but cannot join, the runbook points to a wrong role, ZAK or password field, or to invalid meeting data.

Hugo therefore reviews the values he passes when joining or starting. He checks that each person's role is correct and that the password field holds the right value. For instructors starting as host, he checks the ZAK, which the runbook lists for host start flows when needed. He also verifies meeting data such as `meetingNumber`.